Telling customers in plain text that a sandbox product "runs Claude Code" or comes with it preinstalled is allowed when the statement is accurate. Putting the Claude Code or Anthropic names or logos into a product name, feature name, company name, or logo is not, and neither is implying through them that Anthropic built, endorses, or partners with the product. Beyond these cases, a company needs Anthropic's written permission to use its names or logos, and the governing rules are the Trademark Guidelines at https://www.anthropic.com/legal/trademark-guidelines.